An internal AI impact assessment does not replace a fundamental-rights impact assessment (FRIA) when a regime requires one, so the FRIA or its equivalent is flagged as a deliverable of its own. Public bodies, private entities that provide public services, and certain creditworthiness and insurance-risk-assessment use cases are the deployers of high-risk AI systems said to need one under EU AI Act Art. 27. Both that reading of Art. 27 and the instruction to Claude come from the `aia-generation` skill in Anthropic's claude-for-legal repository.